**Q: Can I run a classifier for information only in Claude Approvals? Free, since nothing depends on it?**

You can run it that way, but it can still cost money. List the classifiers under a rule's `advisory` key in `.claude/approvals.yml`, and they run without the rule depending on their answers:

```yaml
    advisory: [claude/code_review, repo/change_risk]
```

Billing works like this:

- For a `repo/` classifier, such as `repo/change_risk`, each run is billed.
- For `claude/code_review`, you can be billed for a review at each push. That applies even where Code Review is off or is set to review less often.

A condition for the classifier under `reuse` in an enforced rule lets Approvals reuse an earlier review or answer, though some pushes can still get a new, billed review.